A solo in-house lawyer at a landscaping company has not set up any legal database connection. He wants to know how an analysis of a proposed contractor will tell him that its citations were not pulled from one.

The worker-classification skill in Anthropic's claude-for-legal repository (employment-legal plugin) includes a research-connector pre-flight. Before emitting the analysis, Claude checks whether a legal research connector is reachable for the session: Westlaw, CourtListener, or any firm-configured research MCP. If no connector returned results during the research step, or none is configured at run time, Claude records that in the **Sources:** line of the reviewer note. The skill's example wording begins `not connected — cites from training knowledge`.

Each citation recalled from training data keeps its inline `[model knowledge — verify]` tag. The skill tells Claude not to place a standalone banner above the output.